The manual cross-check is a standing step when hill-climbing a Claude-powered app, that is, iterating on it against a fixed eval. It verifies a reported score by hand, for instance by recomputing it from the raw per-case results. Any number that seems too good to be true counts as a measurement bug until this check says otherwise. Building it into the process means such errors are caught by routine instead of by luck.